Coverage reviews shrank from hours to minutes, and client responses after a claim is filed came in hours instead of days, when AIG brought Claude into its claims organization. These results come from early pilots and are reported by Anthropic in its case study "Reinventing commercial underwriting." The tool that AIG piloted is called Claims by AIG Assist.